**Q: Managed Agents outcomes: what header do I need?**

The required beta header is `managed-agents-2026-04-01`. Outcomes, which let a Claude Managed Agents session revise its work until a grader finds that a rubric is satisfied, are in beta on every model and need that value.

The same header comes up when you collect the files that a session produced. Filtering a Files API list request by `scope_id` requires it, so this Python SDK call goes through the `beta` namespace and passes it explicitly:

```python
files = client.beta.files.list(scope_id=session.id, betas=["managed-agents-2026-04-01"])
for file in files:
    print(file.id, file.filename)
```

Here `session` is the Managed Agents session whose output files you want to list.